Blast Radius, a Claude Code mod (a plugin with a hooks module), acts when Claude calls Bash with a command that the mod treats as risky, such as `rm -rf` or `git reset --hard`. It stops the call, works out what the command would touch, and opens a pane with two buttons. **Proceed** runs the command. **Cancel** refuses it, and Claude sees both the refusal and the reason. Any command that is not on the mod's list runs as normal.